Seeing `schema_enforcement_failed` as a message's stop reason means that Claude's response didn't match the schema you supplied. Such mismatches are rare, and the signal is available on models later than Claude 5.5. With the tool runner, the beta Claude SDK helper that runs tools and manages the request/response cycle, look for it on the final message. In Python, `runner.until_done()` returns that message:

```python
final_message = runner.until_done()
if final_message.stop_reason == "schema_enforcement_failed":
    print("The response did not match the schema.")
```